Claude Docs is available on six Claude plans: Free, Pro, Max, Ultra, Team, and Enterprise. Anthropic stated this plan list on December 2, 2026, in the same announcement that let people export most docs shared with them. For more details about Claude Docs, Anthropic directs readers to its Help Center.